A setting such as `field2: "value with spaces"` in a Claude Code plugin's settings file keeps its double quotes if a script only cuts off the key. To get the bare string, the pipeline ends with one more stage, `sed 's/^"\(.*\)"$/\1/'`:

```bash
VALUE=$(echo "$FRONTMATTER" | grep '^field_name:' | sed 's/field_name: *//' | sed 's/^"\(.*\)"$/\1/')
```

For a simple unquoted value, the first three stages (`echo`, `grep` and the first `sed`) are enough. The variable `FRONTMATTER` contains the YAML fields of `.claude/plugin-name.local.md`. Both forms come from the plugin-settings parsing reference in Anthropic's plugin-dev toolkit.